Most workloads on the Claude Platform find their balance of cost and quality without a second model. A team considering a multimodel design should therefore tune one model first, in two steps. Begin by trying each effort level on the model already in use, which is called sweeping effort. Should a gap remain afterward, work out what the stronger Claude model costs on its own at low effort.